**What to check before running a Claude Code channel demo**

If `bun --version` fails, install Bun before going further, because Claude Code's pre-built channel plugins are written as Bun scripts. Check your sign-in as well: it should be a claude.ai account or an API key from the Claude Console, as the research preview doesn't cover Amazon Bedrock, Google Cloud's Agent Platform, or Microsoft Foundry. Members of a Team, Enterprise, or managed Console organization additionally depend on an admin turning channels on in managed settings. With those in place, an installed Claude Code is ready for fakechat, the demo channel that runs a chat UI on localhost.